An operations director has just acquired a machining plant whose capabilities are undocumented and whose ERP, the business system holding costs and quotes, is not yet connected. She asks what a bid recommendation from Claude is worth in that state.

The `customer-inquiry-intake` skill in the Claude for Manufacturing plugin spells out how its bid/no-bid recommendation degrades:

- With no capability profile, the recommendation is constraint-free and says so, because manufacturability cannot have been checked against a profile it did not have.
- With no ERP closed-work-order cost, it scores on capability and dates alone and says so, as no actual-cost comparable is available.
- With no prior quote history, there is no precedent to compare against, and it states that rather than reading the absence as a new part.

The director still gets a recommendation, with each gap that applies stated in it.